**`fetch_all_usage_data` in the Claude Cookbook**

`fetch_all_usage_data` is the Claude Cookbook's Python function for collecting all pages of the Admin API's `usage_report/messages` report. It loops while `page_count < max_pages` (default 10; the CSV export uses 20), copies the base params, adds `page` when a `next_page` value exists, and extends a list with `response["data"]`. It stops on empty `data`, a false `has_more`, a missing `next_page` or an error. This condensed version calls `requests` directly, where `headers` carries the Admin API key:

```python
import requests

URL = "https://api.anthropic.com/v1/organizations/usage_report/messages"

def fetch_all_usage_data(headers, params, max_pages=10):
    all_data, page_count, next_page = [], 0, None
    while page_count < max_pages:
        current_params = params.copy()
        if next_page:
            current_params["page"] = next_page
        try:
            r = requests.get(URL, headers=headers, params=current_params, timeout=30)
            r.raise_for_status()
            response = r.json()
            if not response or not response.get("data"):
                break
            all_data.extend(response["data"])
            page_count += 1
            if not response.get("has_more", False):
                break
            next_page = response.get("next_page")
            if not next_page:
                break
        except Exception as e:
            print(f"Error on page {page_count + 1}: {e}")
            break
    return all_data
```